**A model request without project context or tools, from a Claude Code mod**

A Claude Code mod can ask a model something without sending CLAUDE.md, other project context, or any tools. Such a request carries exactly one user message, which is the mod's `prompt`, and runs on whichever `model` the mod names. The system prompt isn't empty even when the mod gives no instructions: it starts with a short attribution block, and the mod's optional `system` text comes after that block. This is the request that `$.model.complete` in the mods API produces, provided `prompt` is text and the call uses neither the `tools` option nor the `from` option.